Pre-warming is possible with the Claude API's prompt cache, with a caveat: there are things that pre-warming rejects. A developer should check what those are before depending on it. Two other pitfalls of prompt caching (the feature used through `cache_control`) deserve the same check, namely what invalidates the cache and how concurrent requests are timed. All three subjects are treated at `https://platform.claude.com/docs/en/build-with-claude/prompt-caching.md`.